A limit reset, for a Claude Team plan member who has one, returns usage limits to full. The member can use it on the five-hour session limit or on the weekly usage limits. The option is conditional: it applies only when the member actually has a limit reset available to use.